**404 responses from the approve and deny endpoints**

The approve and deny endpoints for spend limit increase requests in the Claude Enterprise Admin API share two 404 conditions. One is that the `slir_` request ID isn't found in the organization. The other is that the requester is no longer a member of the organization. Both apply to `POST /v1/organizations/spend_limit_increase_requests/{spend_limit_increase_request_id}/approve` and to the matching `/deny` path. This API is in public beta and is available to Enterprise organizations with usage credits enabled.